Some uncovered claims patterns can be caught with a query and a threshold, while others call for judgment each time they appear. That split explains why the anthropics/healthcare fraud-detection skill from Anthropic offers two outputs when it looks for gaps in its 22 detectors: deterministic detectors for the first group and adjudicate-time checks for the second. Both kinds are produced by the skill's propose-detectors step, described in PROPOSE-DETECTORS.md.